# Anatomy of a Claude Tag channel response

Three levels can supply a Claude Tag setting for a Slack channel: the channel itself, the workspace that holds it, and the Slack defaults, which are organization-wide values set in claude.ai. The Claude Tag API (beta, Claude Enterprise organizations only) merges them when a channel is read with `include_inherited` set to `true`, and it labels the origin of every value so that the result can be compared with policy.

The response object carries these fields:

| Field | Content |
|---|---|
| `type` | `slack_channel` |
| `id` | The channel's `slch_` ID |
| `slack` | `workspace_id` and `channel_id` |
| `settings` | `enabled`, `instructions`, `model`, `environment_id`, `guest_policy`, `reply_mode` |
| `sources` | One entry per setting, under the same keys |
| `created_at`, `updated_at` | Timestamps |

This excerpt shows all four source types:

```json
"sources": {
  "enabled": {
    "type": "slack_workspace",
    "slack_workspace_id": "slws_011CZkZnWa7xPc3uJfZe5LgT"
  },
  "instructions": [{ "type": "slack_default" }],
  "model": {
    "type": "slack_channel",
    "slack_channel_id": "slch_011CZkZmRt4vNq8sHbYw2KdX"
  },
  "reply_mode": { "type": "default" }
}
```

Here the workspace decides `enabled`, and the channel picks its own `model`. Two types have similar names but different meanings. `slack_default` points to the organization's Slack defaults, whereas `default` marks the built-in value that applies when none of the levels sets anything, as with `reply_mode` above.

The `instructions` entry differs in shape from its neighbors. The text from every level is joined, so several levels can contribute, and the source is a list even when it holds only one item.